Marek maintains a help tool for a municipal permits office. Clerks look up cases by permit number, and the tool often returns text about comparable permits rather than the one they typed. His stopgap is telling clerks to open the files and search them by hand whenever a number is involved.

His tool is a retrieval-augmented generation (RAG) pipeline, which retrieves document chunks for Claude to answer from, and it relies on semantic search alone. Semantic search matches meaning, so an exact ID can slip through. Anthropic's Claude with Google Cloud's Vertex AI course gives the solution for precise term matching: combine semantic search with lexical search, which is classic text search for exact terms, using a technique called BM25. Marek keeps his semantic search, adds a BM25 search over his chunks, runs each question through both and merges the results.